**Timing decides how a hidden workflow problem looks**

Staying within the published limits of Claude Managed Agents (beta) doesn't rule out failure, since the server applies further limits and rules to workflows, the programs that agents write. If it finds an exceeded limit at start, it refuses and creates no run. If the run exceeds one later, it can end with `unknown_error`. A broken rule other than a limit, discovered after the start, can lead to `program_error`. The event common to each of these situations is `workflow_run.error`.